# Code review: a confirmation pane in a Claude Code mod

This JavaScript comes from a Claude Code mod (a plugin that draws in the interface). Its `/confirm` command opens a pane that the user answers and then leaves, and it should work while Claude is busy.

```javascript
on('session.start', async ($, e, next) => {
  await $.command.register({ name: 'confirm', description: 'Confirm the list' })
  return next(e)
})

on('command.run', { command: 'confirm' }, async ($) => {
  await $.ui.open({ id: 'dialog', focus: items.length > 0 })
  return {}
})
```

**The `focus` expression throws on an empty list.** `focus`, `closeOnEscape` and `holdToasts` accept only `true`. A value of `false` produces an error such as `ui.open: focus is true or left out`. Add the field only when the condition holds.

**The command waits for the turn.** A command typed while Claude is working runs after the turn ends unless it was registered with `immediate: true`.

**Toasts can interrupt the decision.** Because this pane is a dialog, `holdToasts: true` fits. In the terminal, a toast raised while this pane is the one showing waits until the hold ends. The hold reaches beyond this mod's `$.ui.toast` calls to other mods' toasts and Claude Code's own short-lived notifications, so a pane that stays open should omit the field.

**The `id` is generic.** `$.ui.open` rejects when another mod has a pane open with the same `id`. The `ui.render` hook checks for this name, and `$.ui.close` takes it again.

The revised calls:

```javascript
await $.command.register({ name: 'confirm', description: 'Confirm the list', immediate: true })

const pane = { id: 'list-confirm', holdToasts: true }
await $.ui.open(items.length > 0 ? { ...pane, focus: true } : pane)

// After the user answers
await $.ui.close({ id: 'list-confirm' })
```